`custom_tool_use_id` is the field that ties a `user.custom_tool_result` to its custom tool call in Claude Managed Agents (beta). The approval event for the same call, `user.tool_confirmation`, uses a different field, `tool_use_id`. Both take the `id` of the `agent.custom_tool_use` event. The result also carries `content`, such as a list with one text block. Because the server can refuse a late result, Python code catches `anthropic.BadRequestError` around the send. Here `result` is the tool's output text.

```python
try:
    client.beta.sessions.events.send(
        session_id,
        events=[
            {
                "type": "user.custom_tool_result",
                "custom_tool_use_id": event.id,
                "content": [{"type": "text", "text": result}],
            },
        ],
    )
except anthropic.BadRequestError as error:
    print(f"  Answer to {event.name} refused: {error.message}")
```